# Briefing: Safari and Apple Devices with the Zoom Meeting SDK for Web

This briefing draws on the browser support reference in the Meeting SDK skill of the Zoom plugin, a partner-built Claude plugin in the anthropics/knowledge-work-plugins repository.

**Supported versions.** Zoom supports a browser's current version and the two before it. With Safari 18 as the current release, that means Safari 16, 17 and 18. Chrome follows the same rule, so a current Chrome 140 gives 138, 139 and 140.

**A supported version can still lack features.** Safari 16 falls inside that example window but below two feature thresholds. Gallery View, which shows 25 videos, needs Safari 17.0+, macOS Sonoma and SDK v2.18.0+. Sending a screen share depends on which of the SDK's two views is in use: Component View supports it, whereas Client View needs Safari 17+ on macOS 14 Sonoma+.

**Stay Awake.** This Component View feature relies on the WakeLock API and works from Safari 16.4. Its thresholds elsewhere are Chrome 116+ and Edge 90+.

**Missing on Safari.** Virtual background is limited to Chrome, Firefox and Edge. Sharing tab audio is limited to Chrome and Edge, and needs SharedArrayBuffer there.

**iPhone and iPad.** Every browser on iOS/iPadOS, including Chrome and Firefox, runs on the same WebKit engine, so the iOS version sets the feature list. SharedArrayBuffer support starts at iOS 15.2, 720p in landscape mode and WakeLock start at iOS 16.4, and iOS 17+ has improved WebRTC performance. Although WakeLock is listed for iOS 16.4+, the feature matrix still marks Stay Awake as unsupported on iOS/iPadOS, as it does on Firefox and Android. Virtual background and tab audio sharing are unsupported on iOS/iPadOS too.